Memory in Claude is on by default on personal plans. It is the feature through which Claude takes notes on what a user says and brings them into later chats, so someone on a personal plan has it running without enabling it first. That default is stated for personal plans; memory can still be off for a user, for example when an institution has turned it off. The stored contents can be read and edited in Settings.